Rotating the token of a GitHub repository mounted in a Claude Managed Agents session requires the ID of that session resource. A Go program can find it by asking for the session's resources and reading `ID` from an entry of the returned `Data`, as in `listed.Data[0].ID`. The listing call is `client.Beta.Sessions.Resources.List`, with `session.ID` passed positionally and an empty `anthropic.BetaSessionResourceListParams{}` after it.

```go
listed, err := client.Beta.Sessions.Resources.List(ctx, session.ID, anthropic.BetaSessionResourceListParams{})
if err != nil {
    panic(err)
}
fmt.Println(listed.Data[0].ID)
```